The `dsar-response` skill in Anthropic's privacy-legal plugin has a gate for users whose configured role is Non-lawyer. Before either letter answering a Data Subject Access Request (DSAR) is sent, it asks whether an attorney has reviewed it and requires an explicit yes. A regulator can review the content, claimed exemptions and omissions, and misstatements become enforcement exposure. Without a review, the skill generates a one-page brief covering the data subject, right invoked, regimes, data located, what is withheld under which exemption, verification posture, deadline and three things to ask. It also points to the professional regulator's referral service for finding a lawyer.